**Deleting a Claude file on Google Cloud (Anthropic managed)**

*Q: I've seen the AWS delete request pass the workspace as a header. Moving to Claude on Google Cloud, the Anthropic managed one, do I just swap the hostname?*

A: More than the hostname changes. In the Delete File request for Google Cloud (Anthropic managed), the project and the workspace go in the URL path, and a gcloud access token serves as the bearer token:

```bash
curl https://claude.googleapis.com/v1/projects/$ANTHROPIC_GOOGLE_CLOUD_PROJECT/locations/global/workspaces/$ANTHROPIC_GOOGLE_CLOUD_WORKSPACE_ID/invoke/v1/files/$FILE_ID \
    -X DELETE \
    -H 'anthropic-version: 2026-10-21' \
    -H "Authorization: Bearer $(gcloud auth application-default print-access-token)"
```

The path names the project, then `locations/global`, then the workspace, and finishes with `/invoke/v1/files/$FILE_ID`. The shell runs `gcloud auth application-default print-access-token` and inserts its output into the `Authorization` header. The method remains `DELETE`, with `anthropic-version` set to `2026-10-21`.